# Worked example: installing a Claude Code plugin from a colleague's message

Priya receives a one-line message from a colleague and types it into a Claude Code session:

```text
/plugin install formatter@team-plugins
```

Claude Code replies `Marketplace "team-plugins" not found`. The part after `@` names a marketplace, the catalog that Claude Code installs the plugin from, and Priya has never added this one. The name doesn't start with `claudeai-`, so Claude Code has no index to look it up in, and the line says nothing about where the marketplace is hosted. She asks her colleague for the source, which will be a GitHub `owner/repo`, a git URL, or a path.

The colleague sends a git address. Priya can add it in the session with `/plugin marketplace add <source>` or from the shell with `claude plugin marketplace add <source>`. Her first attempt fails with `Invalid git URL`. Claude Code inspects every git address before running git, whether it is adding a marketplace, installing a plugin, or running an update. It refuses an unsupported protocol, and it refuses an address that git could read as naming a different server or folder than the one shown. The text after the address in the message names what to change, so she rewrites the address accordingly and runs the command again.

Had the refusal said `is blocked by enterprise policy`, the cause would have been her organization's settings and not this address check.

This time the add succeeds, and she confirms it:

```text
/plugin marketplace list
```

Because a marketplace sent by someone else is third-party, Priya reviews the plugin first, then reruns the original install line.